**Self-check quiz: recovering a plugin create in the Claude Plugins API**

*1. Create a plugin returned a `5xx`. Which request shows whether the plugin was stored?*

The same create, sent again. A marketplace normally holds just one plugin per name, so the way the server answers the second request reveals the fate of the first.

*2. Name the possible answers and the next move for each.*

Success means the first attempt almost certainly left nothing behind, so work from the new response. `409 plugin_name_taken` means you must examine the plugin that holds the name. Anything else is handled as a failed upload in its own right, according to its status.

*3. When is that `409` just an ordinary `plugin_name_taken` error?*

In three cases: the response lacks `details.plugin_id`, the plugin it names is not yours, or that plugin's `created_at` is earlier than your first attempt, after allowing for clock differences.

*4. You planned to identify your upload by `release_notes`, but the value is `null`. May you claim the plugin?*

No. A `null` value, or any other doubt that stops you from telling, means treating the plugin or version as not yours. Giving every build its own `release_notes` value is what makes recognition possible.

*5. The plugin proved to be yours, yet members cannot use its skills. Is recovery finished?*

Not yet. Storage can succeed while the registration of skills with claude.ai, the step that makes them usable, stays incomplete. Move to the troubleshooting steps for the `registration_pending` error.